A recruiting firm's timeline view should display the long job descriptions that Claude posted through a connector. For some calls, the argument reads `sha256:<hash>:<path>` instead of prose.

That string is a reference. In organizations where Claude passes connector text through a file, the Compliance API's remote session transcript (Claude Enterprise only) puts it in the `tool_use` block's `input` in place of a long text argument. The matching `tool_result` ends with one entry for each reference: the line `[Text from file sha256:<hash>:<path>]`, followed by the text. The view can pair each reference with its entry.

Some references will have no partner. The entry can be missing when the call was denied, when the user stopped Claude while it was running, when the text was edited before sending, or when the session ran on a self-hosted runner pool. File uploads and attachments use the same kind of reference and get no entry.